**Does `max_tokens` limit how much of a page gets loaded?**

*I've been lowering `max_tokens` hoping to shrink fetched pages. Also, can Claude's answer cite the page it read?*

The setting for page size lives on the web fetch tool and is called `max_content_tokens`, the maximum content length in tokens. Citations for fetched content are enabled there too. Both parameters are optional in a Messages API tool definition:

```json
{
  "type": "web_fetch_20250910",
  "name": "web_fetch",
  "citations": { "enabled": true },
  "max_content_tokens": 100000
}
```

The 100000 is an example value. Content beyond the limit is truncated, the limit is approximate, and it applies to text and not to binary content such as PDFs. In Managed Agents, the `web_fetch` entry accepts `max_content_tokens` but web fetch has no `citations` option.